**Q: One coworker says Claude Sonnet 5.6 uses 30 percent more tokens, and another says nothing changed. Who's right?**

Either could be, because it depends on the model you're leaving. The tokenizer, which splits text into tokens, is the deciding factor:

* **From Claude Sonnet 5.5, Sonnet 5 or Haiku 5.5:** Claude Sonnet 5.6 uses the same tokenizer.
* **From Claude Sonnet 4.6, Sonnet 4.5, Sonnet 4 or Haiku 4.5:** The same text produces about 30 percent more tokens, depending on the content. Revisit `max_tokens` and your cost estimates.

"Nothing changed" still goes too far. The API can add a different number of tokens for your system prompt and tools, whichever model you start from. Compare token usage on a few whole requests before you trust either estimate.